**In my curl scripts, a limit of 50 meant 50 results. Is it the same with `ant`?**

No, because the Anthropic CLI paginates for you. `ant` list endpoints auto-paginate, and `--limit` only sets the server page size, meaning how many results come back per page. It does not stop the command from continuing to later pages.

The global flag that caps the total number of results is `--max-items`:

```sh
ant beta:sessions:events list --session-id session_01... --max-items 50 --format json
```

Note the `--format json`. At a terminal, a list command without `--format` opens the interactive `explore` TUI, which ignores `--max-items` on lists and streams.